**HTTP 400 when editing a service account in the Claude API**

A 400 response to a request that edits a service account (a named non-human identity in your organization) can mean that the account is archived. Archived accounts are closed to updates, and trying to change one produces that status. When the error appears, check whether the `service_account_id` in the path belongs to an archived account. The rule comes from the Claude API's beta Update Service Account endpoint, `POST /v1/organizations/service_accounts/{service_account_id}`.